Before adding anything to her agency's Claude setup, Grace Kaya, an account director at a translation firm, wants to know which actions a Slack task plugin would expose. In particular, she wonders whether it can record time and reopen finished work.

The Claude marketplace listing for Chaser, a Slack-native project management and task app, names 11 tools:

```
tasks_acknowledge
tasks_complete
tasks_complete_for
tasks_complete_for_all
tasks_create
tasks_delete
tasks_info
tasks_list
tasks_log_time
tasks_reopen
tasks_update
```

Every name begins with `tasks_`. Three of them are completion tools: `tasks_complete`, `tasks_complete_for` and `tasks_complete_for_all`. Grace finds `tasks_log_time` and `tasks_reopen` on the list, whose names match both of her questions. The listing gives only the names, without parameters or descriptions for each tool.